**Troubleshooting: a Delete Plugin request does not succeed**

This entry covers failed calls to `DELETE /v1/organizations/plugins/{plugin_id}`, the Delete Plugin endpoint in the Plugins API of the Claude API. Work through the checks in order.

**Is the organization eligible?** Only Claude Enterprise organizations have the Plugins API. A Claude Platform (Claude Console) organization does not, and an organization with HIPAA readiness enabled is excluded too.

**Is the credential right?** The endpoint accepts an Admin API key, and that key needs the `write:plugins` scope.

**Are the headers complete?** The absence of `anthropic-beta: ce-plugins-2026-09-01` is not itself a fault, since that header is accepted but optional. A request that omits it, however, has to carry `anthropic-version`, for example `anthropic-version: 2026-10-21`.

**Did you get HTTP 400?** Find out which marketplace the Plugin is in. Deletion through the endpoint works only for a Plugin in a `manual` marketplace. When the Plugin is synchronized from a repository, the endpoint answers 400, and the fix is to take the Plugin out of that repository.

**Does the body name an error code?** Read `error.details.error_code` in the response. This endpoint has two codes of its own: `cmek_key_disabled`, which comes with HTTP 400, and `sandbox_egress_restricted`, which comes with HTTP 403. Because a 400 has more than one possible cause, the status alone does not identify the problem. The general HTTP errors that any method can return are also possible here.